Jonas, a solo developer who runs a recipe-planning service, registered an endpoint for his Anthropic traces an hour ago. His dashboard is still empty, and he wants to know whether anything has been delivered or has failed.

The answer is in `items.delivery_health.traces`, part of the Anthropic Terraform provider's `anthropic_telemetry_destinations` data source. It holds the most recent results of span deliveries to each destination in three fields. `last_error` describes the most recent failure and is null if no delivery has failed yet. `last_error_at` is the time of that failure and is null until a delivery first fails. `last_success_at` is the time of the latest success and is null if no delivery has succeeded yet.

```hcl
data "anthropic_telemetry_destinations" "all" {}

output "health" {
  value = data.anthropic_telemetry_destinations.all.items[*].delivery_health.traces
}
```

If all three are null, no delivery has succeeded or failed so far.